**What to set up before tools can run on your machines**

To have a Claude Managed Agents (beta) agent's bash and file tool calls executed on your infrastructure, you need a program to perform them, a credential for that program, and an environment for new sessions to reference. These are the worker you run, the environment key generated in the Claude Console, and the `self_hosted` environment. The key drops out on Claude Models on Google Cloud (Anthropic managed) and Claude Platform on AWS. Together, these additions make up the switch to a self-hosted sandbox.